**Q: Our company is on a Claude Enterprise plan. A friend on a Team plan says there's a new Plugins page. Did we get it at the same time?**

No, Team plans came first. A claude.com changelog entry announced that the Plugins page in Claude had started rolling out to Team plans and that Enterprise plans would follow "in the coming weeks." The Plugins page is a single place for finding, adding, and managing what you add to Claude, namely skills, connectors, and plugins. The entry described Team plans as "starting to get" the page, which means it announced the beginning of a rollout and not its completion. It gave no specific date for Enterprise plans.